**The `-??????` suffix in Claude apps gateway's secret ARNs**

The `-??????` ending on each ARN in the secrets-read IAM policy for Claude apps gateway on AWS matches exactly the six random characters that AWS Secrets Manager appends. Keep that suffix and list one ARN per secret. Substituting a `*` wildcard would also match other secrets in a shared account. The AWS example's list, with `AWS_REGION` and `ACCOUNT_ID` filled in by the shell:

```json
"Resource": [
  "arn:aws:secretsmanager:${AWS_REGION}:${ACCOUNT_ID}:secret:gateway-jwt-secret-??????",
  "arn:aws:secretsmanager:${AWS_REGION}:${ACCOUNT_ID}:secret:gateway-oidc-client-secret-??????",
  "arn:aws:secretsmanager:${AWS_REGION}:${ACCOUNT_ID}:secret:gateway-postgres-url-??????"
]
```